# Pipeline design: provisioning and smoke-testing a grant

A release pipeline for self-hosted Claude Managed Agents can add a `wag` vault credential and then check it. That credential uses a workload authorization grant (beta): the server signs a JWT for the agent and exchanges it for an OAuth token that an MCP server accepts.

**Stage 1, create.**

```bash
ant beta:vaults:credentials create \
  --vault-id vlt_011CZkZDLs7fYzm3hXhGLUvx \
  --display-name Tickets \
  --beta managed-agents-2026-04-01,self-hosted-2026-12-01 \
  --auth '{type: wag, mcp_server_url: "https://mcp.example.com/tickets", scope: "tickets:read"}'
```

The pipeline never pipes `auth` into the command, since some `ant` releases silently drop `scope` from standard input. It names both betas because `--beta` replaces the default. Of the requests involved in giving an agent access, only this one needs `self-hosted-2026-12-01`.

**Stage 2, assert on the response.** A clean exit proves too little. If the scope or tenant that was sent is missing or `null` in the response, the stage deletes the credential and adds it again as in stage 1.

**Stage 3, test with sessions.** The validation endpoint for OAuth credentials has no place here: it can't test a `wag` credential and answers with a `400` error. Session events decide the first two tests:

| Session | Required event |
|---|---|
| Only this vault, asked for an MCP tool | `agent.mcp_tool_result` containing the tool's answer |
| No vault, same request | `session.error` showing `no credential is stored` for this MCP server's entry |

The first session can wait for a tool confirmation, so the stage must confirm the call when that happens. Refusal tests with an unknown agent and a forbidden scope follow, checked against server logs.

**Retry policy.** A failed step is never retried alone. Someone fixes the cause, the pipeline waits 5 minutes, and every step runs again in new sessions before agents rely on the grant.